Luis manages support for a bicycle shop. His chatbot answers simple return questions well in testing, yet he has never tried it on a sale item or on a topic that the shop's policies skip.

The Claude Cookbook recipe "Generate synthetic test data for your prompt template" suits this gap, since it has Claude invent policy documents and customer questions for testing. In the Python recipe's example, the planning text that `claude-sonnet-5-5` wrote before generating values makes two relevant points. Including a few edge-case details, such as exceptions and conditions, in the generated policies makes a test case more useful. A policy-grounded bot should also handle questions that the policies cover, only partly cover, or don't cover.

One generated test case made clearance items final sale, then had a customer ask to return a used clearance purchase. Luis can generate similar cases and check that his bot invents no information.